**Kubernetes and Docker Compose recipes with the git proxy**

The Kubernetes and Docker Compose recipes that Anthropic publishes for deploying Claude Code self-hosted runners use `--capacity 4`. The Anthropic git proxy requires one session per runner process. If you add `--use-anthropic-git-proxy` or `CLAUDE_RUNNER_USE_GIT_PROXY=1` to either recipe and leave the capacity unchanged, the runner exits at startup every time your orchestrator restarts it. Set `--capacity 1` and run more replicas for parallelism. Self-hosted environments are in public beta on Team and Enterprise plans.